Because a Claude Managed Agents session's event stream is open-ended, PHP's default buffered PSR-18 client never returns from it. This holds for the first connection and equally for a stream reopened mid-session after a disconnect. The remedy in the Claude PHP SDK is a Guzzle client created with streaming switched on, supplied per call as the `'transporter'` entry of `requestOptions`. Only `streamStream()` takes it; calls such as `list()` and `send()` keep the default client.

```php
// Reconnecting: reopen the stream with a streaming Guzzle client
$streamingClient = new GuzzleHttp\Client(['stream' => true]);
$stream = $client->beta->sessions->events->streamStream(
    $session->id,
    requestOptions: ['transporter' => $streamingClient],
);
```